`/review` is an alias of Claude Code's `/code-review` command, which checks code changes for correctness bugs. With no target it reviews the current diff. You can instead hand it a pull request number, a branch, or a path. A second alias, `/ship:review`, also maps to `/code-review`. For a deep review that runs in the cloud, use `/code-review ultra`.

```text
/review 1234
```

This example reviews pull request number 1234.